Anthropic loses access to an Enterprise Frontier Safeguards (EFS) bucket when a stack update, made after "Test setup" has passed, alters `BucketName`, `OrganizationId` or `UserProfileId`. Choose the bucket name carefully at the start, using lower-case letters, digits and hyphens and no dots. For a permitted update, rerun the CloudFormation deploy command and pass the new value explicitly. A different value inside the template file does not replace the old one for a parameter that is missing from `--parameter-overrides`.